Getting one page of organization members or all of them from the Claude Admin API in Rust depends on how the list call is finished. Ending it with `.await` yields a single page, and ending it with `.auto_pager()` pages automatically. Either way, the Rust SDK first needs its Admin API support switched on, which is done with `cargo add anthropic --features admin`.

```rust
// one page
client.beta().organization().users().list(UserListParams::new().limit(10)).await

// auto-paging
client.beta().organization().users().list(UserListParams::new().limit(10)).auto_pager()
```